**I tried handing the whole response to my JSON parser and didn't get my fields. Shouldn't a Claude structured output in Java just be the JSON? A fuller sample would help too.**

The response holds content blocks, and the JSON matching your raw schema is the text of a text block. In the Claude Java SDK, stream `content()`, keep the text blocks with `flatMap`, take the first one, and read its text with Jackson:

```java
String json = client.messages().create(createParams).content().stream()
    .flatMap(contentBlock -> contentBlock.text().stream())
    .findFirst()
    .orElseThrow()
    .text();

JsonNode result = new ObjectMapper().readTree(json);
```

Here `createParams` is the `MessageCreateParams` carrying your schema, and `orElseThrow()` throws if no text block is present. For a longer sample that builds a nested schema with arrays and descriptions, open `StructuredOutputsRawExample.java` in the `anthropics/anthropic-sdk-java` repository.